**Q: Every evening I bounce between my calendar and my inbox to work out what tomorrow's meetings are really about, and then I hunt for rooms. Is there anything from Anthropic that could take that over?**

Claude in Chrome, the browser extension that lets Claude operate web pages for you, covers that routine. It can open your Google Calendar and check the attendee list of each meeting. It can then switch to Gmail and search for relevant threads with those same people. Booking conference rooms is also within its reach. You point Claude at the calendar and tell it what to look for, and it handles the cross-referencing between calendar and email, surfaces what needs your attention, and can fix the gaps.